**Handling OAuth secrets and scope changes in a Zoom Phone app**

After the scopes of a Zoom app have been changed, the app has to be re-authorized. Its OAuth secrets, such as the `ZOOM_CLIENT_SECRET` value used for token exchange, belong on the server side and nowhere else. Both instructions come from the Notes of "Zoom Phone Environment Variables", the reference in the Zoom Phone skill of the Zoom plugin for Claude, which is partner-built and kept in the anthropics/knowledge-work-plugins repository.